Deciding which blocks in a Claude API response to answer comes down to where each tool executes. Calls that Anthropic carries out need no reply; they have IDs starting with `srvtoolu_` and the type `server_tool_use`. Calls that the application must execute, whether to a tool the developer defined or to an Anthropic-schema one like Bash, each need a `tool_result` in return. Those have the type `tool_use`, and the tools behind them are called client tools.